# How to Run the Pre-Deployment Checklist for a Zoom Video SDK Windows App

The Zoom plugin's UI Integration Guide for the Zoom Video SDK on Windows, published in anthropics/knowledge-work-plugins, has a production checklist meant for use before deploying. It has eight items:

```
[ ] Audio: Set audioOption.connect = false, start in onSessionJoin
[ ] Video: Subscribe only after onUserJoin/onUserVideoStatusChanged
[ ] Memory: Track and cleanup all native handlers
[ ] Threading: Marshal all UI updates to main thread
[ ] Disposal: Implement IDisposable with destructor/finalizer
[ ] Frame Rate: Throttle video at 30fps to prevent UI lock
[ ] Error Handling: Try/catch all SDK calls
[ ] Cleanup: LeaveSession before Cleanup on app close
```

One way to work through it is by theme.

1. **Check the order of calls.** Confirm that `audioOption.connect` is `false` and that audio starts in the `onSessionJoin` callback. Confirm that video subscriptions wait for `onUserJoin` or `onUserVideoStatusChanged`, and that `LeaveSession` comes before `Cleanup` when the app closes.
2. **Check resource ownership.** Every native handler the app creates should be tracked so that it can be cleaned up. `IDisposable` should be implemented, with a destructor or finalizer.
3. **Check the interface thread.** Marshaling means passing work to the main thread so that it runs there, and the checklist asks for this on all UI updates. Video should also be throttled at 30fps, which the checklist gives as the way to keep the UI from locking.
4. **Check failure handling.** Each SDK call belongs inside a try/catch block, and the checklist says this of all SDK calls.

When the four passes are done, all eight boxes (audio, video, memory, threading, disposal, frame rate, error handling and cleanup) have been covered.